**Q: If I leave the Artifacts server off `allowedMcpServers`, Claude Code blocks it, correct?**

Not since Claude Code 2.1.337. That release changed `allowedMcpServers`, the allow list for MCP servers, so that it no longer blocks Claude Code's own Artifacts server. Omitting the Artifacts server from that list therefore doesn't shut it off.

Two controls still block it. One is `deniedMcpServers`, the deny list for MCP servers. The other is your organization's Artifacts setting. An administrator who relied on the allow list to keep the Artifacts server out before 2.1.337 needs to use one of those two instead. The change is stated only for Claude Code's own Artifacts server.